# Configuration review: a proposed tenant allowlist rule for Claude for Government

An administrator submits a proxy change that sets the tenant restriction header, which names the Claude for Government tenants reachable from the agency network:

```text
Anthropic-Allowed-Tenant-Ids: umb_00000000-0000-4000-8000-000000000000, our-agency
```

**Comment 1: invalid entry.** `our-agency` is not a tenant ID. One invalid value is enough for Claude for Government to reject the request with HTTP 400 and `tenant_restriction_header_invalid`. Each entry must be a lowercase UUID with dashes, optionally prefixed with `umb_`. Make sure as well that the value can never end up blank, because an empty header, or one holding only commas or whitespace, gets the same 400.

**Comment 2: list size.** Two entries are fine. If more tenants are added later, stop at 64, since a longer list is rejected with the same status and code.

**Comment 3: no test plan.** Before the broad rollout, temporarily swap the allowlist for a validly formatted tenant ID the agency does not own and sign in to the agency's tenant from a browser routed through the proxy. The page **This account isn't permitted from this network** should appear, and a direct API request should return HTTP 403 with `tenant_restriction_violation`. Then set the agency's real tenant ID and repeat the request, which should succeed.

**Comment 4: no allowlist record.** Refusals never reveal which tenants are permitted. Keep a written copy of the allowlist with the proxy configuration, so the help desk can respond to blocked users without looking inside the appliance.